Each company sign-in to an LLM gateway from Claude Code uses, by default, a redirect address with the host `127.0.0.1` and a free port chosen for that sign-in. An administrator can change both parts. To use `"localhost"`, the only other accepted host, set the string `redirectHost`. To fix the port, give a number in `redirectPort`. The two fields belong to the managed `inferenceIdpOidc` object, which requires Claude Code v2.1.347 or later.